**Q: I built my first mod with Claude Code and want a friend to try it. I heard the plugin-authoring skill tells you how someone else installs it. Is that so?**

Yes. Claude Code 2.1.290 improved the built-in `plugin-authoring` skill in exactly this respect. When the skill is in use, Claude gives you the one command that another person runs to install the mod you made. It also writes that command in a README's install section. You can pass the single command straight to your friend, or point them to the install section of the README, where the same command is recorded.